**Q: We call Claude through an SDK and are weighing options for dealing with refusals. In what situations does the client-side approach make sense?**

Client-side fallback, the beta SDK middleware that resends a refused Messages API request to the next model on your list, fits three situations. The first is when you use the SDK and the API can't do the retry for your model or platform. The second is when you'd like a single setting to apply to every request a client sends. The third is when you want to pick the fallback models yourself and have each conversation stay on whichever model answered. Where server-side fallback is available to you, choose that, since it takes one request where the client-side version takes two.